The chief medical officer of a biotech startup is asked by her board under what conditions their planned trial could be stopped ahead of schedule.

Section 10.2 of the clinical-trial-protocol skill, in Anthropic's anthropics/life-sciences repository, lists six circumstances for early study termination:

1. The safety profile is unacceptable, meaning the rate or severity of serious adverse events (SAEs) exceeds acceptable risk.
2. An interim analysis shows futility, a low probability of achieving the study objectives.
3. External data from other studies make the study obsolete or unethical.
4. FDA or another regulatory body requests termination.
5. The sponsor decides to stop for business, financial or strategic reasons.
6. Enrollment is inadequate, with too few participants recruited within a reasonable timeframe.

She can point out to the board that the fifth circumstance is a decision the company itself would make as sponsor.